The advisor tool on Claude Platform gives an executor model a second model, the advisor, that it can consult. Anthropic checked how often Claude Sonnet 5.5 did so with a Claude Opus 5.5 advisor, running one attempt on each of 20 SWE-bench Pro problems. At its default effort, `high`, Claude Sonnet 5.5 did not consult the advisor on any of the 20. The result was the same with and without the system prompt for coding tasks that Anthropic suggests for the advisor tool.